**Q: Who actually enforces `allowedWorkspaceFolders` in an SSH remote session, the desktop app or the host? And which list counts?**

Claude Desktop does the check first. When `allowedWorkspaceFolders` is set, it checks every file read, search, and edit before the operation happens.

There is a fallback on Linux and macOS hosts. If the Claude Code engine on the host gets no answer from Claude Desktop within about 10 seconds, it can check the path itself. This requires an engine that was started by Claude Desktop 6.6395.0 or later. In that case the engine uses the list that was in force when the engine started, which may be older than the list you have configured now.